**Q: Big repo, full of tests, fixtures and `node_modules`. What does the Claude Security plugin for Claude Code do with all that?**

A: In a large repository it concentrates on code an attacker can reach and treats tests, fixtures and generated code as background. A dedicated secrets pass still checks fixtures for real committed keys. Vendored and installed third-party code, such as `node_modules` or a virtual environment, is handled separately: unless you point the scan at it, a codebase scan is told to read there only to understand your own code and to report no finding there. A scan of changes, which reviews a diff, still reviews a change to such code.